**What does the evaluation in the claude-cookbooks content moderation cookbook actually test?**

It tests the whole pipeline. The cookbook, "Content policy enforcement with Claude", lives in `capabilities/content_moderation` of the anthropics/claude-cookbooks GitHub repository. Content moderation there means checking content against a written policy and deciding whether to publish it, reject it, or send it to a human reviewer. The evaluation takes the labeled samples for all three of the cookbook's domains, each stored at `data/<domain>/samples.jsonl`, and runs the full moderation pipeline against them. Every decision that the pipeline reaches is then compared with the expected label for that sample.